**Q: Our builds need an internal package registry, a private database and a couple of in-house command-line tools. Can Claude Code cloud sessions get at those without us opening anything to the internet?**

Yes, with a Claude Code self-hosted environment, which is in public beta on Team and Enterprise plans and off by default. Sessions routed to it execute inside your network, so they can reach internal services, databases, and registries without you exposing those to the public internet.

Your command-line tools go into the runner image. A runner is the program on your hosts that executes sessions, and you build its image yourself. Pre-install compilers, SDKs, and internal CLIs there, and every session starts ready to build.